# Worked example: reading a cited Claude API response

The Claude Cookbook citations notebook, written in Python with the model `claude-sonnet-5-5`, sends the Claude API a plain text article titled "Loyalty Program Details" about the fictional store PetWorld. Citations are enabled, and the document block's `context` field (a note Claude can use but cannot cite) warns that the article has gone 12 months without an update. The user asks how the program works and when points expire.

The reply's `content` is a list of seven `text` blocks. The first is an introduction with no citations. Three blocks state facts from the article and each carries a `citations` array. Two blocks contain only "\n\n". The first cited block looks like this:

```json
{
  "type": "text",
  "text": "PetWorld's loyalty program is straightforward - you earn 1 point for every dollar you spend. These points can be redeemed once you reach 100 points, which will get you a $5 reward that you can use on your next purchase.",
  "citations": [
    {
      "type": "char_location",
      "cited_text": "PetWorld offers a loyalty program where customers earn 1 point for every dollar spent. Once you accumulate 100 points, you'll receive a $5 reward that can be used on your next purchase. ",
      "document_title": "Loyalty Program Details"
    }
  ]
}
```

Because the document is plain text, the citation type is `char_location`. Its `cited_text` is the quoted passage, and `document_title` repeats the `title` from the document block. This citation spans two consecutive sentences; the citations about expiry and about checking a balance hold one sentence each.

The seventh block shows the effect of `context`. In the notebook's `claude-sonnet-5-5` example, Claude finished by saying that details may have changed and that the user should confirm current terms with PetWorld. That block has no `citations`, and all three citations quote only the article's `data` text.